**The build lab can't reach GitHub**

Amara administers workstations on a network where outbound connections are limited and GitHub isn't reachable. Her developers want language-server lookups in Claude Code, and their usual install command is this:

```shell
/plugin install typescript-lsp@claude-plugins-official
```

That command installs from the official Claude Code plugin marketplace, which is hosted on GitHub. Installing from it requires network access to GitHub, and these machines don't have it.

On a restricted network, the route is to add the marketplace from a location the workstations can reach: an internal Git host or a local path. Developers then install from that marketplace instead. For a code intelligence plugin, the kind that lets Claude jump to definitions and find references, Amara also has to get the language's language server binary onto each developer's machine.